**Q: If I register the EFS bucket from Python, I never have to open the Claude Console, correct?**

You still do, for the Terraform file. With Enterprise Frontier Safeguards (EFS, in beta) on Google Cloud, the Admin API route has four steps: register the bucket through the API, download the file from the Claude Console, apply it, and activate the bucket through the API. Registering with the Python SDK only creates Anthropic's record:

```python
import anthropic

client = anthropic.Anthropic()
storage = client.beta.organization.external_storage.create(
    display_name="Claude retention",
    provider_config={
        "type": "gcp",
        "project_number": "123456789012",
        "bucket_name": "acme-claude-retention",
        "region": "us-east5",
    },
)
```

The Terraform file creates the bucket, its key, custom roles and the grants to Anthropic's accounts, and readies the bucket for Transcripts and Safety Cases. The Console route is download, apply, test.